A Rust program that already has an agent ID and an environment ID for Claude Managed Agents (beta) still needs a session ID before it can send or stream events. To get one, fill in a `SessionCreateParams`, hand it to the `create` method of the beta `sessions()` resource, await the result and read `id` from what comes back.

```rust
use anthropic::types::beta::sessions::SessionCreateParams;

let params = SessionCreateParams::builder()
    .agent(&agent_id)
    .environment_id(&environment_id)
    .build();
let session_id = client.beta().sessions().create(params).await?.id;
```